**Q: I set thinking `display` on Claude Sonnet 5.6, but our activity feed, which draws only `text` blocks, still looks dead during long tool runs. What's missing?**

The rendering half. Restoring progress updates on Claude Sonnet 5.6 takes a request change and an interface change.

In the request, `display` must be `"updates"` (summaries of progress updates only, with the `thinking-display-updates-2026-08-18` beta header) or `"summarized"` (reasoning summaries plus the updates). In the interface, render `text` blocks and non-empty `thinking` blocks, keeping the order in which they arrive. A feed that reads only `text` blocks misses any update longer than a sentence or two, since Sonnet 5.6 places those in `thinking` blocks.

You can also ask for progress updates in your prompt.